**Q: My understanding is that an archived federation rule stops working entirely for token exchange, and that Terraform hides it from the list by default. Is that correct?**

Both parts are correct. In the `anthropic_federation_rules` data source of the Anthropic Terraform provider, a rule whose `archived_at` String is set is archived and rejects token exchange. The optional `include_archived` argument defaults to false, so archived rules are returned only when you set it to true.

```hcl
data "anthropic_federation_rules" "with_archived" {
  include_archived = true
}
```

With that setting, `archived_at` tells you which entries in `items` are archived. The companion field `archived_by_actor_id` gives the tagged ID (`user_` or `svac_`) of the actor that archived the rule.